A parser that treats the third field of a Claude structured outputs object as the price can pick up the wrong value. If the object is a strict tool input (from a tool with `strict: true`), any property can appear anywhere. If it is a JSON output, optional properties can take any position with most schemas, and only the required ones follow the order given in the schema's `properties`. These are the property ordering rules of structured outputs, and the safe habit under them is to read each value by its key.